J.P. Morgan Asset Management (55ip) is a connector listed in the Claude marketplace on claude.com. Its listing sums up the purpose in one line: "Develop and analyze personalized, tax-aware portfolio transition scenarios." A portfolio transition here means moving a client's existing holdings into a new investment strategy, and the intended users are advisors planning such a move. Access is limited, because the connector capability is for existing 55ip clients only.